**What the xlsx skill in the Excel demo agent can do**

*I had the impression that the xlsx skill in the claude-agent-sdk-demos Excel agent only generates brand-new files. My use case is editing a workbook that already has formulas in it. Am I out of luck?*

No, editing is covered. The xlsx skill used by the Excel agent in `excel-demo/agent` of anthropics/claude-agent-sdk-demos can modify existing spreadsheets while preserving their formulas. Creating new spreadsheets with formulas and formatting is just one of its five capabilities. The skill also reads and analyzes spreadsheet data, provides data analysis and visualization, and recalculates formulas using LibreOffice.